# Reading 404 responses from the Compliance API's organization endpoints

The Compliance API is the family of Anthropic endpoints under `/v1/compliance/*`. Its organization, role, and group endpoints answer with HTTP 404 and the type `not_found_error` when the ID in the path does not match a record the caller can read. The path ID is `org_uuid`, `role_id`, or `group_id`, depending on the endpoint.

Either the ID does not exist, or it no longer belongs to a tree that the calling key can read. An ID that worked earlier can stop working, because roles and groups can be deleted and an organization can be unlinked from its parent tree.

The messages differ in detail. The organization message quotes the ID:

```text
The "ce86b5f3-7c16-48b3-a9f3-e1d2c4b8a0f1" organization does not exist or the requester is not authorized to access it.
```

Roles and groups get generic text: `Role not found.` and `Group not found.`

Recovery has two parts. Check the ID against the list endpoint for that kind of resource, and then compare it with recent organization, role, or group activities in the Activity Feed, the API's feed of activity records.

The settings endpoint, `GET /v1/compliance/organizations/{organization_id}/settings`, has a 404 of its own, with a message saying the organization was "not found in this organization's hierarchy". One body covers three causes: the key does not cover that organization, the ID is not a valid UUID, or the endpoint is not enabled for the parent organization. The sameness is intentional, and it keeps the response from revealing whether an organization exists.

Start by verifying the ID with List organizations. An ID that checks out there and still draws a 404 points to the third cause, and the fix is to contact your Anthropic representative.